The closing task file in `/math-proof:siege` (math-proof plugin) asks a worker to prove or refute the missing statement, the one step still lacking from the judge's chain to the goal. It must include an explicit sentence about partial answers: a proof for only some of the cases the statement covers, such as a sub-class of its objects or a sub-range of its parameters, does not answer the question. The same sentence says that such a result should still be reported if it is all that was found.